A city-planning consultancy streams long zoning reports from Claude on a Node.js server and wants a silent connection to survive a quarter of an hour before giving up.

Two separate limits stand in the way. In the Anthropic TypeScript SDK (`@anthropic-ai/sdk`), a stream that has started fails after 5 minutes without data by default. The `streamIdleTimeout` option changes that, on the client or on a single Claude API request. It takes milliseconds, or `null` for no limit. On Node.js, `fetch` also enforces a 5-minute limit of its own, so the SDK option alone is not enough there. The second limit is raised by passing an `Agent` from `undici` version 7, with a longer `bodyTimeout`, as the `dispatcher` in `fetchOptions`.

```typescript
import { Agent } from "undici"; // version 7

const client = new Anthropic({
  streamIdleTimeout: 15 * 60 * 1000,
  fetchOptions: { dispatcher: new Agent({ bodyTimeout: 15 * 60 * 1000 }) }
});
```